**Q: Hi, fairly new here. My company uses Claude Models on Google Cloud (Anthropic managed), and may add Claude Platform on AWS. Does eager input streaming work on both, or only for certain models?**

Both, and for all models. The `eager_input_streaming` field, which you set to `true` on a tool so its input streams without per-parameter buffering, is available on the Claude API, Claude Platform on AWS, Claude Models on Google Cloud (Anthropic managed), Vertex AI and Microsoft Foundry.

Amazon Bedrock is a separate entry in that list. It supports the field too, though older deployments (Opus 4.5 / 4.6, Sonnet 4.0 / 4.5, Haiku 4.5) have returned a 400 on it.

Platform support doesn't cover whatever sits in between: a proxy or gateway in front of the API may reject the field.